**I'm checking `~/Library/Logs/Claude` on a Mac for Cowork workspace logs and nothing recent is there. We're on a third-party deployment of Claude Desktop.**

You are looking in the old location. For third-party (3P) deployments, Claude Desktop v2.110.0 (2026-09-15) changed where macOS writes the Cowork workspace's log files and the other native log files. They moved from `~/Library/Logs/Claude` to `~/Library/Logs/Claude-3p`, the folder that holds the rest of the deployment's logs. Check `~/Library/Logs/Claude-3p` on Macs running v2.110.0 or later, and update any log-collection script or support instructions that still point at the old folder.